**Our team wrote a Claude Code mod that checks tool calls. Can it get to events before the mods our developers install themselves?**

Yes. A mod is a plugin that runs code inside Claude Code, and each event passes through the mods in turn. List your organization's mod by id (such as `acme-guard@acme-tools`) under `prependPlugins` in managed settings. It then sees every event ahead of any user's mod and sees the result after them, which lets it change the event, refuse it, or skip the users' mods. Also name `sec-default@builtin` in the list to keep the built-in guard.

On Claude Code v2.1.323 or later, check that your hooks still reach other mods' controls and drawings. A `ui.focus` hook, for example, needs a wider matcher to receive other mods' `$.ui.focus` calls.